"Our users never type anything to Claude, so we can skip the paperwork," says a product manager at a solar-monitoring company whose Claude API pipeline writes daily output summaries. That conclusion needs Anthropic's confirmation first.

Offerings in which end users, the people outside the company who use its product, can't direct or prompt the model are called non-promptable. The company classifies each offering in its product. The **Platform Zero Data Retention terms** become unnecessary for those offerings only once the Anthropic account team confirms that the company has only non-promptable offerings.

Three questions still go to the account team: how the zero data retention eligibility check applies, how to separate traffic, and how many user profiles the company needs.